**Evidence that an agent cannot rewrite**

The openshell-policy design in anthropics/claude-quickstarts does not trust the agent or any process in its NVIDIA OpenShell sandbox, so the record of network use has to be out of the agent's reach. It should also survive a sandbox stopping without a last-minute copy. Both needs are met by placing the collector outside: `agentpolicy collect-audit` sits alongside the sandboxes and takes their decisions from the gateway's stream. What it has gathered is beyond anything the agent can alter, and a sandbox can stop with nothing left to extract from it.